**What does a release workflow look like as a Claude Code plugin slash command?**

The plugin-dev command-development skill in Anthropic's claude-plugins-official repository has one: the "Multi-Script Workflow" example, `commands/release.md`. It takes a version as its first argument, `$1`, sets `allowed-tools: Bash(*), Read`, and runs four plugin scripts sequentially in numbered steps:

```markdown
**Step 1 - Pre-release validation:**
!`bash ${CLAUDE_PLUGIN_ROOT}/scripts/pre-release-check.sh $1`

**Step 2 - Build artifacts:**
!`bash ${CLAUDE_PLUGIN_ROOT}/scripts/build-release.sh $1`

**Step 3 - Run test suite:**
!`bash ${CLAUDE_PLUGIN_ROOT}/scripts/run-tests.sh`

**Step 4 - Package release:**
!`bash ${CLAUDE_PLUGIN_ROOT}/scripts/package.sh $1`
```

Only the test step runs without the version. Claude is then asked to review all step outputs and report any failures or warnings, the build artifacts location, a test results summary, next steps for deployment and a rollback plan if needed.